A board game café has built a rules referee for its tablets. Players describe a tangled situation involving several cards, and Claude Opus 4.8 rules on it through the Claude API. The developer assumed that the model would deliberate before ruling on the hard cases, so she sent plain requests containing only the rulebook and the question.

Those requests run with thinking off. On Claude Opus 4.8, adaptive thinking, the mode in which the model thinks before it responds when it is triggered to do so, is opt-in. It is enabled only when the request explicitly sets this:

```text
thinking: {type: "adaptive"}
```

Every referee request that should be able to think needs that setting, because leaving it out means no thinking. Once it is on, how often Claude Opus 4.8 thinks can be steered with guidance in the prompt.